Three dependent actions mean three round trips when Claude uses tools the standard way on the Claude API. To read a profile, look up orders and then check inventory, Claude issues a call, takes the result into its context, reasons over it and only then moves on, paying in latency and tokens each time. Most of that intermediate data has no later use. The feature designed to address this cost, by having Claude write one script that makes the calls, is programmatic tool calling (PTC).